**Domain allowlist and plugin-listed requests**

**Domain allowlist** is a setting that an Owner sets on Claude Team and Enterprise plans, in **Organization settings > Capabilities**. Setting it to **None** does not necessarily stop plugins such as those in Claude Science from making web requests. When the **Allow network egress** and **Allow plugin-listed web requests** toggles on that page are both on, code in the cloud can make the requests that a member's plugins list, even with the allowlist at **None**.